An Azure administrator named Kwame gets a message from the developer tools team: their Claude apps gateway now has an identity, and they need it to be allowed to call Claude through the company's Microsoft Foundry resource. They ask which role to request.

Either of two roles does it. Kwame grants the gateway's identity the `Foundry User` role or the `Cognitive Services User` role, and he makes the assignment on the Microsoft Foundry resource. That is the resource named in the team's `foundry` upstream, the `gateway.yaml` entry that routes model requests to Microsoft Foundry:

```yaml
upstreams:
  - provider: foundry
    resource: example-foundry
    auth: { use_azure_ad: true }
```

Here he would assign the role on `example-foundry`. With `use_azure_ad: true`, the identity in question is whichever one `DefaultAzureCredential` resolves to, such as a Managed Identity on AKS, ACI or App Service.